Browser actions in VS Code no longer trigger a question when a Claude Code session is in auto or bypass mode, provided Claude in Chrome is enabled by default. The reason is that the session's permission mode now decides the matter for those actions too. Anthropic made this change to Claude in Chrome in Claude Code 2.1.349.